The `vsql-extension-builder` skill in the VillageSQL Skills plugin for Claude does not depend on hardcoded references to the VillageSQL Extension Framework (VEF) API. It discovers the current VEF API dynamically by reading live SDK headers. The plugin's marketplace listing says this approach ensures compatibility across SDK updates when the skill builds extensions for VillageSQL, which is MySQL with extensions.